**`office_metrics` in List User Activity**

`office_metrics` reports a user's Office Agent activity, broken out by Office product. The object appears in rows from List User Activity (`GET /v1/organizations/analytics/users`), a beta Claude API endpoint available to organizations on a Claude Enterprise plan through an API key with the `read:analytics` scope. Its four fields are `excel`, `outlook`, `powerpoint` and `word`, and each is a `BetaAnalyticsOfficeProductMetrics` object covering activity within that one product.